**The uncached run in the Claude Cookbooks latency data**

To compare its baseline with and without prompt caching, the Claude Cookbooks latency optimization notebook needs attempts in which no request carried `cache_control`. That run had a single setting and 3 rounds. It produced 462 task attempts, every one of which counts, with nothing excluded by rule. Each is marked "off" in the `caching` field and stored as a line of `baseline.jsonl`, under `latency_optimization/results` in anthropics/claude-cookbooks.